Marcus keeps his Claude Code setup in a dotfiles repository, and each project's `.claude` folder is a symbolic link to it. When he tries to check his skills, he gets an error and none of the files are examined:

```bash
claude plugin validate .claude/skills
```

The link is the cause. If the `skills`, `agents`, or `commands` directory that you pass to `claude plugin validate` is itself a symlink, or its parent `.claude` directory is, Claude Code reports an error and checks nothing in it.

The fix is to name the real directory. With the actual files stored under `~/dotfiles/.claude/skills`, Marcus runs:

```bash
claude plugin validate ~/dotfiles/.claude/skills
```

A linked entry inside that directory is treated differently: Claude Code skips it and prints a warning.